**Q: I'd love the `!` commands I type in Claude Code to run in PowerShell, and same for the command blocks in a skill I wrote. One setting or two?**

Two, one for each place. For interactive `!` commands, set `defaultShell` in `settings.json`:

```json
{
  "defaultShell": "powershell"
}
```

For a skill, which is a reusable prompt-based workflow, add this line to its frontmatter so that its `` !`command` `` blocks run in PowerShell:

```yaml
shell: powershell
```

Both settings require Claude Code's PowerShell tool to be enabled. If it isn't already on for your platform, set `CLAUDE_CODE_USE_POWERSHELL_TOOL=1`. On Linux, macOS, and WSL the tool also needs PowerShell 7 or later, with `pwsh` on your `PATH`.